**300 skills plus 300 skills**

Picture two agents in one Claude Managed Agents (beta) session, each bringing 300 skills with no overlap between the sets. Neither agent comes near 500 alone, but the session would hold 600 distinct skills, which is too many. Skills, the on-demand packages of domain expertise that agents use, are counted once across all agents in a session. The rule in play is the per-session skill limit, and its value is 500.